**The no sign-in option for MCP servers**

No sign-in is one of the three options that Claude supports for an MCP server, alongside an API key and OAuth. A server set up this way runs its tools for anyone who has its URL. Choose it only if all of the server's tools are safe for anyone on the internet to use. A tool counts as safe when it reads only public data, changes nothing, and costs you little to run. A server that searches public help pages is an example that qualifies.